Haiku is often less loaded, which makes it a model to consider when the Claude API returns 529 Overloaded (`overloaded_error`). A 529 reflects high API demand or service capacity being reached. Retrying with exponential backoff is the first fix, and using a different model is one of the further workarounds. The word "often" matters: a lighter load on Haiku is a tendency and not a guarantee.